**A finished response, yet "no saved transcript"**

A Claude Code background session that did complete a response can still be refused with "This session has no saved transcript" on older releases. A possible cause there is an unreadable folder under `~/.claude/projects`, which could lead the transcript scan to overlook the saved conversation. Check your version and update if needed. The scan tolerates such folders starting with v2.1.214, so the problem affects only versions before that one.